Platform Awareness is a component of Delegation, the AI Fluency competency about deciding how work is shared between a person and AI. Claude Academy's AI Fluency Framework Foundations course defines it as knowing what different AI systems can do. The definition covers both sides of each system, its capabilities and its limitations. Platform Awareness sits alongside Problem Awareness and Task Delegation as one of Delegation's three components.